# Test plan for a tool-continuation helper (Claude API, Python SDK)

The helper under test continues a turn after `claude-opus-5-6` calls tools. Server tools are run by the API, and client tools are run by our code through the `run_tool` function passed in.

```python
def continue_turn(client, tools, messages, response, run_tool):
    tool_results = [
        {"type": "tool_result", "tool_use_id": block.id, "content": run_tool(block)}
        for block in response.content
        if block.type == "tool_use"
    ]
    if response.stop_reason == "tool_use" and tool_results:
        return client.messages.create(
            model="claude-opus-5-6",
            max_tokens=4096,
            tools=tools,
            messages=[
                *messages,
                {"role": "assistant", "content": response.content},
                {"role": "user", "content": tool_results},
            ],
        )
    return response
```

**Case 1: a server call and a client call together.** The response holds a `web_fetch` `server_tool_use` block with no result and one `tool_use` block. Only the client call is answered, and `tools` is passed unchanged. The deferred fetch runs on the second request, so the first block of the returned content should be `web_fetch_tool_result`.

**Case 2: client calls only.** No special handling exists or is needed. The turn follows the same branch and sends `tool_result` blocks.

**Case 3: server calls only, finished.** The list of results is empty and the response is returned untouched, because server result blocks are normally already present.

**Case 4: server calls only, suspended.** With `stop_reason` `pause_turn`, the helper returns the response and the caller re-sends it as-is. If the request enables Resumable Messages (beta), the caller continues with the resumption token.

**Case 5: two client calls, one answer dropped on purpose.** Expect the client tool error that begins "`tool_use` ids were found without `tool_result` blocks immediately after:" and ends "Each `tool_use` block must have a corresponding `tool_result` block in the next message." An empty set of results, or content placed ahead of them, should fail the same way.